**Optional versus core fields on a `tool_result` block**

A `tool_result` block answers a Claude API tool call with `type` set to `tool_result` and `tool_use_id` set to the `id` of the `tool_use` block it responds to. Both `content` and `is_error` are optional, with `is_error` set to `true` if the tool failed or the call was invalid. An empty result is valid:

```json
{
  "role": "user",
  "content": [
    {
      "type": "tool_result",
      "tool_use_id": "toolu_01A09q90qw90lq917835lq9"
    }
  ]
}
```